If a Claude session is compromised, one thing that matters is how long it stays valid. By default, a session remains active as long as the user stays active. An organization can put a limit on that window by setting a maximum session length for all of its users, after which they must sign in again. The setting that does this, on Enterprise plans and in Console accounts, is called Shortened session length.